**Q: We're rolling out Claude for Excel and Word through our LLM gateway. Where's the best place to put the gateway token, in the manifest URL?**

Ideally it goes in neither the manifest nor a URL. For the Claude for M365 add-ins (Excel, PowerPoint, Word, and Outlook) deployed with third-party platforms, two approaches are preferred:

- **Bootstrap endpoint:** set `bootstrap_url` and `entra_sso=1` in the manifest. Your endpoint validates the user's Microsoft Entra token and returns `gateway_token` in its response.
- **Entra ID sign-in:** set `gateway_auth_source=entra`, and the add-in sends the user's own Entra access token to your gateway. This option needs a gateway that validates Entra tokens, your own Entra app registration, and the manifest keys `entra_sso=1`, `graph_client_id`, and `entra_scope`.

If you keep URL configuration anyway, put the token after `#`, never after `?`.